**Can one self-hosted box run two concurrent Managed Agents sessions that attach the same memory store?**

Not when they share a filesystem on that host. The SDK worker (`EnvironmentWorker`) for self-hosted Claude Managed Agents mounts a memory store at a path under `/mnt/memory/` derived from the store's name, so both sessions would need the identical path, and the worker refuses a work item when that path is occupied. The fix is to give every session its own sandbox. In the sandbox-per-session pattern, a poller claims work items and starts a fresh container for each one, which avoids the collision automatically. Each container's entrypoint should call the SDK worker's `handle_item()` (`handleItem()` in TypeScript, `HandleItem()` in Go).